Alphabetical order by `path`, the field that gives each notebook's location from the repository root, is what Claude is asked to preserve when placing a new entry in the Claude Cookbooks `registry.yaml`. A fallback covers the case where the ordering is unclear: the entry goes at the end of the file. This placement rule is the last output instruction in `.claude/commands/add-registry.md`, the `add-registry` command.